# The Workspace object returned by Get Workspace

When the Claude API's Get Workspace endpoint succeeds with status 200, the body is a `Workspace` object. The published example reads as follows.

```json
{
  "id": "wrkspc_01AbCdEfGhJkLmNpQrStUvWx",
  "archived_at": "2024-11-01T23:59:27.427722Z",
  "compartment_id": "f8a7b6c5-4d3e-4f1a-8b9c-0d1e2f3a4b5c",
  "created_at": "2024-10-30T23:58:27.427722Z",
  "data_residency": {
    "allowed_inference_geos": "unrestricted",
    "default_inference_geo": "global",
    "workspace_geo": "us"
  },
  "display_color": "#6C5BB9",
  "external_key_id": "ekey_01SDCCSbTxrXDpWc1phhtcfK",
  "name": "Workspace Name",
  "tags": {
    "env": "prod",
    "team": "platform"
  },
  "type": "workspace",
  "user_profile_id": "uprof_01SDCCSbTxrXDpWc1phhtcfK"
}
```

The fields are easiest to learn in groups.

**Identifiers.** Four fields in this example hold IDs, and they look different from one another. The Workspace's own `id` starts with `wrkspc_`. The `external_key_id` starts with `ekey_`, and the `user_profile_id` starts with `uprof_`. The `compartment_id` has no such prefix and is written as a UUID-style string. Beside them, `type` carries the value `"workspace"`.

**Descriptive fields.** The `name` is a plain string. The `display_color` is a hex color, `"#6C5BB9"` here. The `tags` field is an object whose keys and values are strings in this example, pairing `env` with `"prod"` and `team` with `"platform"`.

**Timestamps.** Both `created_at` and `archived_at` appear as timestamps with fractional seconds and a trailing `Z`, as in `"2024-10-30T23:58:27.427722Z"`.

**Data residency.** The `data_residency` field is a nested object with three members: `allowed_inference_geos`, `default_inference_geo` and `workspace_geo`. The example sets them to `"unrestricted"`, `"global"` and `"us"`, in that order. These are the values of one sample Workspace, so code should read them from the response rather than assume them.